**DMCA safe harbor, 17 U.S.C. § 512(c)**

The DMCA safe harbor in § 512(c) concerns a service provider that hosts user content. The infringement-triage skill (ip-legal plugin, anthropics/claude-for-legal) lists its conditions: a designated agent, a notice-and-takedown procedure, no actual or red-flag knowledge, no financial benefit attributable to infringement the provider could control, and expeditious takedown on valid notice. A repeat-infringer policy is also required. The safe harbor does not cover direct infringement by the service provider itself.